**Can I get failed SSH sandbox or policy checks from Claude Desktop into our OpenTelemetry setup? What should I filter on?**

Yes. Once `otlpEndpoint` is set in Claude Desktop's configuration, your OpenTelemetry collector receives an event when a sandbox check or a policy check fails in an SSH remote session. Filter on the `service.name` value `claude-desktop`. The two events are `desktop_ssh_sandbox_check_failed` and `desktop_ssh_policy_check_failed`. One setting switches them off: with `otlpDesktopLogLevel` set to `off`, the collector receives neither event, so check that key if you expect failures and see nothing arrive.